A game studio built a helper to answer questions during a seasonal event, and the event has ended. The developer has been marking finished helpers in a wiki page with a hand-typed date. He wants his Java cleanup job to shelve this one on the platform and record when that happened.

Claude Managed Agents (beta) has an archive operation for agents, the persistent objects that hold a model, system prompt and tools. In the Java SDK, `client.beta().agents().archive(...)` takes the agent ID and returns an object with the archive time:

```java
var archived = client.beta().agents().archive(agent.id());
System.out.println("Archived at: " + archived.archivedAt().orElseThrow());
```

`archivedAt()` returns an `Optional`, so the value has to be unwrapped before use. The example does this with `.orElseThrow()`, which yields the value or throws if the `Optional` is empty.